A number saying where an event sits in a log is a claim, not evidence. Access Transparency events on Claude Platform carry such a number, counted from zero, because each one is appended to the organization's beta transparency log as a leaf before the Compliance API's Activity Feed serves it. The field holding it is `transparency_log_leaf_index`. An event with the value 2, for example, points to the third leaf, yet it counts as committed only after an inclusion check passes.